**I've used the Anthropic Rust SDK for a while, and several beta resources only offer `archive`. Do an organization's external keys have a real delete, and what does it return?**

They do. In the Anthropic Rust SDK (anthropic-sdk-rust), `client.beta().organization().external_keys()` is a beta group whose `delete` sends an HTTP `DELETE`. These are its calls for managing keys, with the type that awaiting each one returns:

| Method | Endpoint | Returns |
| --- | --- | --- |
| `create(ExternalKeyCreateParams)` | `POST /v1/organizations/external_keys` | `BetaExternalKey` |
| `list(ExternalKeyListParams)` | `GET /v1/organizations/external_keys` | `Page<BetaExternalKey>` |
| `retrieve(ExternalKeyRetrieveParams)` | `GET /v1/organizations/external_keys/{external_key_id}` | `BetaExternalKey` |
| `update(ExternalKeyUpdateParams)` | `POST /v1/organizations/external_keys/{external_key_id}` | `BetaExternalKey` |
| `delete(ExternalKeyDeleteParams)` | `DELETE /v1/organizations/external_keys/{external_key_id}` | `ExternalKeyDeleteResponse` |

Notice that `delete` returns `ExternalKeyDeleteResponse`, a different type from the key, and that its name has no `Beta` prefix.